**Q: Argument order question: where in `client.Messages.New` does the OpenTelemetry conversation ID go? Anthropic Go SDK.**

After `ctx` and `params`, as a request option:

```go
message, err := client.Messages.New(ctx, params, option.WithOpenTelemetryConversationID("conv_42"))
```

The first argument is the Go context, the second is your Messages API request parameters, and `option.WithOpenTelemetryConversationID` follows them with the ID as a string. Here the ID is "conv_42"; substitute whatever identifier your application uses for the conversation.

Passed this way, the option belongs to that single Messages API call. You don't need to build a new client to tag a different conversation. On the next call, pass the option again with the ID that applies to that request.